"We shipped that fix already, so why do the sales reps still see the old behavior?" A developer at a solar installer gets this message about the company's Claude add-on and confirms that the new build was uploaded.

The Plugins API (Claude Enterprise only; not Claude Console organizations or those with HIPAA readiness enabled) tracks the newest stored version separately from the version members receive. Fetching `GET /v1/organizations/plugins/{plugin_id}` with an Enterprise Admin API key holding `read:plugins` shows both:

```json
{
  "served_version_id": "pluginver_01Km7tL4pR9xF5sU2zV3jP6q",
  "served_version_pinned": true,
  "latest_version_id": "pluginver_01Jd5sK2nQ8wE4rT6yU1iO3p"
}
```

Here the two IDs differ and `served_version_pinned` is `true`, so the plugin is pinned to an earlier version. The newer one is stored, but members are not served it. Promoting it means changing the served version through `POST /v1/organizations/plugins/{plugin_id}`, which takes the `write:plugins` scope.